# Comparing Notion parent types: page, block and database

The notion-api skill in Anthropic's claude-tag-plugins repository comes with a Notion API reference that names five types for an object's `parent` field: `data_source_id`, `database_id`, `page_id`, `block_id` and `workspace`. Three of them, compared here, point to a containing page, block or database.

| Parent object | What has this parent |
|---|---|
| `{"type": "page_id", "page_id": "..."}` | A sub-page or an inline database |
| `{"type": "block_id", "block_id": "..."}` | A block nested under another block |
| `{"type": "database_id", "database_id": "..."}` | A data source |

The `page_id` type is the only one of the three with two listed uses. A page placed within another page has it, and so does an inline database.

The `block_id` type concerns nesting among blocks, the units of content such as `paragraph`, `toggle` or `bulleted_list_item`. When one block is nested under another, its parent gives the ID of that outer block. `GET /blocks/{id}/children` goes the opposite direction and lists a block's direct children.

The `database_id` type links the two layers of a database. A database is a container, and each data source inside it owns a schema and rows. The data source's parent identifies that container database. The same link appears when another data source is added to an existing database: the body of `POST /data_sources` is `{parent:{database_id}, title?, properties}`.

These types can form a chain. A data source has a `database_id` parent naming its database, and if that database is inline, the database has a `page_id` parent naming its page.